A campsite's reservation helper pages its developer at night whenever a lookup among its functions comes back with nothing. Most alerts turn out to be campers asking for things the site never offered, such as canoe repair.

The assistant uses the Claude API's tool search tool with `claude-sonnet-5-6`, and the alert rule treats two different outcomes as one. Both arrive in a `tool_search_tool_result` block, and the `type` inside its `content` tells them apart. A search that ran and matched nothing is not an error. It returns an empty `tool_references` array:

```json
{
  "type": "tool_search_tool_search_result",
  "tool_references": []
}
```

A search that failed during execution has content of type `tool_search_tool_result_error`, with an `error_code` and an `error_message`, in an HTTP 200 response. The developer should alert on that second type and log empty results separately.